A fashion stylist whose audience mostly watches short clips wants to know whether ChatPlace will make videos, not only swipeable image posts. In Anthropic's case study, ChatPlace named video as its next step: extending its script-to-publication pipeline to generate short-form Reels from the same conversation that today produces a carousel post. This was a stated plan, not a shipped feature. ChatPlace was also working on knowledge retrieval architectures as AI Agent, its DM and comment product, scales across thousands of concurrent accounts and millions of conversations. CEO Ilia Pankratov said, "We're figuring out how to surface the most relevant context from large, multi-account databases without sacrificing response quality or speed."